**Q: My impression is that the Astronomer Data Agents plugin is just a DAG generator for Claude. Does it do anything once the pipeline is written?**

It does more than generate DAGs, the pipeline definitions used by Apache Airflow. According to its Claude marketplace listing, Astronomer Data Agents gives Claude 22+ specialized skills that span the full data pipeline lifecycle. Authoring DAGs with best practices is one part of that. The other areas that the listing names are debugging pipeline failures, tracing data lineage (where data comes from and where it goes), profiling warehouse tables, and managing deployments, both local and in the cloud.